# Approval rules for changes that touch an EFS S3 bucket

A reviewer who approves AWS changes can apply these rules to any Amazon S3 bucket serving as customer-owned storage for Enterprise Frontier Safeguards (EFS, in beta).

| Proposed change | Decision | Reason |
| --- | --- | --- |
| Disable the bucket's KMS key | Refuse while the bucket is kept | Writes and reads start to fail until the key is enabled again. |
| Schedule the key's deletion | Refuse while the bucket is kept | Writes and reads start to fail, and AWS KMS deletes the key after the waiting period. |
| Change or remove a workspace's bucket with Safety Cases open | Hold | Respond and wait for them to close, or Anthropic might not read your response file. |
| Re-create a deleted bucket that a workspace used, under its old name | Refuse while its storage destination is listed | A new bucket with a new name is required. |
| Repair removed IAM roles by updating, deleting or adding a CloudFormation stack | Refuse | Contact your Anthropic account team at once instead. |
| Repair removed IAM roles by rerunning Terraform | Approve with conditions | See below. |

The Terraform approval holds only for the apply command in the header of the bucket's Terraform file, run in the same folder as before with the same region and values, because the roles must be restored exactly as they were. If the folder is missing, contact the account team at once.

A key deletion that slipped through review can still be undone. Cancel it before the chosen waiting period of 7 to 30 days ends, then enable the key, which AWS leaves disabled. After the period, everything the key encrypted is unreadable to everyone.